**How does Claude for Healthcare get a patient's chart out of an EHR?**

Through the `fhir` skill, which the plugin lists for providers. It connects to an electronic health record (EHR) system's FHIR R4 endpoint using SMART on FHIR and pulls a patient's chart and notes. The top-level README of Anthropic's anthropics/healthcare repository names Epic, Oracle Health/Cerner, MEDITECH, athenahealth "or any SMART-on-FHIR endpoint" as targets. The plugin's FHIR connector is read-only by default; write tools need an explicit opt-in scope at login and should not be pointed at a production EHR. The whole plugin is experimental and meant for evaluation against test or sandbox systems.